**Printing each message as the loop runs, in two languages**

*I maintain a C# app and a Go app that both use Claude's tool runner. I have a `runner` in each and want to see every message it yields. What's the loop?*

Each SDK follows its language's own iteration style, and the tool runner is in beta in both. With the Claude C# SDK, the runner itself is what you enumerate, asynchronously:

```csharp
await foreach (var message in runner)
{
    Console.WriteLine(message);
}
```

With the Claude Go SDK, you range over `runner.All(ctx)`, where `ctx` is a `context.Context`. Every pass delivers a message and an error, so test `err` before touching the message:

```go
for message, err := range runner.All(ctx) {
	if err != nil {
		log.Fatal(err)
	}
	fmt.Println(message)
}
```